**TS dev here. I looked for the file policy class next to `ToolError` and got confused. What's the right import and options object?**

For the TypeScript SDK's browser toolset (beta), import `BetaNodeFilePolicy` from the `/node` path, `@anthropic-ai/sdk/helpers/beta/toolsets/node`. A driver that supports uploads is built like this:

```typescript
import { BetaNodeFilePolicy } from "@anthropic-ai/sdk/helpers/beta/toolsets/node";

const browser = new MyBrowser(backend, {
  configs: { file_upload: { enabled: true } },
  confirm: makeConfirm(),
  urlPolicy,
  filePolicy: new BetaNodeFilePolicy({
    uploadRoots: ["/task/uploads"],
    downloadDir: "/task/downloads",
    exposeDownloadPaths: false
  })
});
```

`MyBrowser` is your driver and has to implement `file_upload`. `makeConfirm()` is a function you write that returns the approval callable, which is required once `file_upload` is enabled. `urlPolicy` is your function for checking `navigate` URLs. The member name stays `file_upload`, while the policy's options are camelCase. The policy covers only a browser that shares the SDK process's filesystem.